**Revocation response: `revoked_connection_ids`**

The body of an HTTP 200 reply from the Claude Platform OAuth (beta) revocation endpoint holds `revoked_connection_ids`, the IDs of the connections that the request ended:

```json
{
  "revoked_connection_ids": ["ocon_01HV9Z"]
}
```

The array comes back empty when the token or ID is unknown or belongs to another app, when the connection has already ended, or when the request ended a token but no connection. Nothing in the response says which of these applied.